**Q: Claude in Chrome started working for our users although `isLocalDevMcpEnabled` is `false`. We use the Enterprise Admin Console. How do I keep it off?**

Turn off Claude in Chrome in the Enterprise Admin Console itself. Claude Desktop v20.24353.0 (2027-01-05) changed Claude in Chrome for third-party (3P) deployments with the console so that it also runs where `isLocalDevMcpEnabled` is `false`.

In other words, a `false` value for that setting no longer keeps Claude in Chrome from running on devices with this version. If you relied on it for that purpose, the console's own control for Claude in Chrome is the one to use.